"Encrypt Tokens at Rest" is one of the best practices in the OAuth token lifecycle guide of the partner-built Zoom plugin for Claude. It says a Zoom token should be encrypted before it is written to the database and should not be stored in plain text. In the guide's example, the encrypted value is what reaches the database query:

```javascript
const encrypted = encrypt(access_token, CIPHER_KEY);
await db.query('UPDATE users SET token = ? WHERE id = ?', [encrypted, userId]);
```